Four questions shape the pattern analysis of a quality failure in a plant: did the measured characteristic drift under statistical process control (SPC), do the failures group by something, was there a maintenance event shortly before they began, and has the problem happened before? These are the checks for SPC drift, clustering, maintenance correlation and recurrence. Anthropic defines them in pattern-checks.md, a reference file of the root-cause-capa skill, which belongs to the Claude for Manufacturing plugin kept in anthropics/claude-plugins-official on GitHub.